Drawing an architecture sketch for a car-wash loyalty platform, a PHP developer needs to decide which Claude-related jobs go in the deployment box and which go in the web application box.

Claude Managed Agents divides the work into two planes. The control plane covers creating and updating agents and environments, and the `ant` CLI should own it: definitions are kept as version-controlled files and synced with `ant apply`. The data plane covers running sessions with the stored agent ID, and the application's own code owns it.

For the loyalty platform, editing the assistant's system prompt is control-plane work done through files and the CLI. Answering a member's question is data-plane work, in which PHP calls `$client->beta->sessions->create` with the saved ID. The split works because agents are persistent. If the team must provision programmatically, `$client->beta->agents->create` in the Anthropic PHP SDK does so, during setup rather than per request.